Requirements can shift after a Claude Enterprise MCP tunnel is up. Perhaps the certificate authority (CA) key is in the deployment today and now has to be held in your own certificate system, which only "your own server certificate" provides. The way there is to set up a second install with the new option, and that install replaces the running one. This is how you change the certificate option of a running install.